**Is `display` an adaptive-only option? We're on manual budgets with Claude Opus 4.6 and don't need the reasoning text returned.**

It works with both `type: "adaptive"` and `type: "enabled"`. The `display` field sits inside the Claude API `thinking` parameter and sets what each `thinking` block in the response holds. With `"summarized"`, the block's `thinking` field contains a summary of the thinking. With `"omitted"`, that field is empty.

For your Claude Opus 4.6 setup, where `"summarized"` is the default, ask for the empty version:

```json
{"thinking": {"type": "enabled", "budget_tokens": 8000, "display": "omitted"}}
```

One warning: an empty `thinking` field doesn't make the block disposable. Pass the block back to the API even when there is no text in it.